**Spotting mixed runner versions in a Claude Code fleet**

*After an upgrade last month we found a couple of our self-hosted Claude Code runners still on the old build. Can Prometheus tell me when the fleet isn't all on one version?*

Yes, the sample alert `ClaudeRunnerVersionDrift` does this for Claude Code self-hosted environments, a public beta on Team and Enterprise plans. Runners, the processes that execute cloud sessions on your hosts, expose `claude_code_self_hosted_runner_info`. The rule groups that series by `version` and counts the distinct versions:

```yaml
- alert: ClaudeRunnerVersionDrift
  expr: count(count by (version) (claude_code_self_hosted_runner_info)) > 1
  for: 30m
  labels: {severity: info}
  annotations:
    summary: "Runners are running mixed versions"
```

More than one version has to persist for 30 minutes before it fires, and its severity is `info`. Like the other sample rules, it can be tuned for your fleet.